A nonprofit's operations lead has been adding up each member's cap in a spreadsheet to estimate the worst-case monthly bill for extra Claude usage. She would rather have one ceiling for everyone.

On Team and seat-based Enterprise plans, the organization-wide monthly spend limit does that. It governs total usage credit spend (credits that let members work past their seat's included usage) across the entire organization, whatever individual or seat limits exist. As an Owner, she opens Organization settings > Usage, where the Usage and spend limits section shows the current figure or Unlimited. She clicks "Adjust limit," types an amount, and clicks "Set spend limit." Clicking "Set to unlimited" in the same window removes the ceiling. Either change applies immediately, so lowering the limit mid-month takes hold right away.